What it takes to get started with Claude Science, including tutorials and best practices, is one topic of an on-demand webinar from Anthropic. The same session explains the company's reasons for building this AI workbench for scientific research and the problems it solves for scientists, and it shows in live demos how Claude accelerates scientific discovery. These three topics make up the learning agenda of the "Claude Science AMA" webinar.